Why would a Bundle credential's timestamp advance after a request that seemed to change nothing? In the Claude Tag API (beta, restricted to Claude Enterprise organizations), requests that alter nothing cause no write, but that doesn't hold once the request includes the credential's secret. Sending the secret always moves the timestamp, which is `updated_at` in the JSON, `updatedAt` in Java and PHP, and `UpdatedAt` in C# and Go.